**Q: Column layout for the stockout and purchase order tables in StockPilot's weekly report?**

The template in the StockPilot weekly-report skill (anthropics/cwc-workshops) fixes the header rows for both tables:

```markdown
## Stockouts (on_hand = 0)
| SKU | Product | Warehouse | Days out |

## Open POs
| PO | SKU | Qty | Supplier | ETA |
```

Stockouts, the table of items with zero on hand, has four columns: SKU, Product, Warehouse and Days out. Open POs, the table of open purchase orders, has five: PO, SKU, Qty, Supplier and ETA. SKU is the one column that the two tables share.